After a call to Claude returns without an exception, a newsletter scheduler's developer assumes that the reply object is sound and queues it for later formatting. The Anthropic C# SDK makes no such promise by default. In rare cases the Claude API might return a response that doesn't match the expected type, and the SDK lets that pass silently at first. `AnthropicInvalidDataException` appears only when code directly accesses the affected property, which here could be deep in the formatting step.

To check one response completely as soon as it arrives, call `Validate` on it. With `client` as an `AnthropicClient` and `parameters` as a `MessageCreateParams`:

```csharp
var message = await client.Messages.Create(parameters);
message.Validate();
```

That call checks upfront that the whole response is well-typed, before the scheduler puts the message in its queue.